**Running sessions that suddenly refuse turns**

A Claude Managed Agents session that worked earlier may start refusing turns, while attempts to create new sessions from the same agent also fail. For an agent with a pinned geography, one explanation is that the workspace stopped allowing that geography. Older pins get no exemption, because workspaces depend on them for compliance. Compare the `inference_geo` value in the agent's `model` object with the workspace's current `allowed_inference_geos`.